A completely broken runner can tie with a careful one in a retrieval eval for a Claude application if "none" is an accepted response and the grader files failures under that same label. The risk also applies to detection and classification evals. Stating that nothing was found, as in "no vulnerabilities found", is an asserted negative. Empty, crashed, truncated or unparseable output is something else and needs its own label: no answer.